One of the pods that let Claude query a cinema chain's showtime database refuses to become Ready, and the engineer on shift doesn't know where the self-test lives.

For a Claude Enterprise MCP tunnel installed with Helm, the tunnel client's `doctor` command runs inside the `tunnel-client` container. Pick a pod that isn't Ready and put its name in place of `<pod>`:

```bash
kubectl -n mcp-tunnel exec <pod> -c tunnel-client -- \
  /tunnel-client doctor --config /etc/tunnel-client/config/tunnel-client-config.yaml
```

Look at the pod's status before running it. If the status isn't `Running`, treat the problem as a rollout that doesn't finish and apply the fix for that status. Otherwise, read the output and fix the check that fails. An install with a different install name uses that name wherever `mcp-tunnel` appears.